Notifications from two different listeners arrive mixed together in Tomasz's command-line agent. It launches a local Model Context Protocol (MCP) server over STDIO, where all messages share one channel, and he has been guessing which listener each message belongs to.

Under SEP-2575, the Final MCP proposal created 2025-06-18, guessing is unnecessary. Every notification delivered as part of an active `subscriptions/listen` subscription MUST carry that subscription's request ID in `_meta`, under the key `io.modelcontextprotocol/subscriptionId`:

```json
{
  "jsonrpc": "2.0",
  "method": "notifications/tools/list_changed",
  "params": {
    "_meta": {
      "io.modelcontextprotocol/subscriptionId": "<original listen request id>"
    }
  }
}
```

Tomasz keeps a map from each listen request's JSON-RPC ID to its handler, reads this key on each incoming notification, and dispatches accordingly. SEP-2575 records the design as accepted; changes made after finalization appear in the current MCP specification, which is authoritative.